`messages.create()`, `messages.stream()` and `messages.parse()` lost three keyword arguments in version 1.x of the `anthropic` Python SDK: `temperature`, `top_p` and `top_k`. The matching `beta.messages` methods and `beta.messages.tool_runner()` lost them as well. Supplying any of these sampling parameters raises `TypeError`. Deleting the argument is the default fix when moving Claude API code from 0.x.

```python
# 0.x
client.messages.create(..., top_p=0.9)

# 1.x
client.messages.create(...)
```